Every morning Amara finds that her nightly inventory workflow stalled at 2 a.m., waiting for someone to approve access to a Model Context Protocol (MCP) server. Her stopgap is to log in by hand before going home and hope that the run gets through.

The cause is a mismatch of patterns. The core MCP authorization framework, built on OAuth 2.0, handles well the case of a person who interactively grants permission. Machine-to-machine integrations, including background services, CI pipelines and automated workflows like Amara's, have no human in the loop and must authenticate without an interactive consent flow. The official extensions in the modelcontextprotocol/ext-auth repository address this gap. For her workflow the relevant one is OAuth Client Credentials, which requires no user interaction. It is never active by default, so the MCP client in her workflow must explicitly support it.